**Design note: mixed sync and async calls in a release agent on the Claude API**

Our release agent has four tools: Anthropic's bash tool, the custom tools `security_scan` and `deploy`, and the wait tool, which lets Claude wait for a result. It runs on a model that supports async tools, the feature in which an application answers a slow call at once with `status: "running"` and delivers the outcome when it's ready.

**Status is chosen call by call.** With parallel tool use, Claude may request several tools in one response, and such a response can mix async calls with ordinary ones. The loop therefore looks at each call separately and returns the first results for all of them in one message.

**Only custom tools qualify.** A call can be async only when its tool is a custom tool that the request defines. If a response calls both `security_scan` and bash, the scan can get a running result and the bash call can't, because bash is an Anthropic-schema client tool. Server tools, MCP connector tools, the wait tool and calls made by Claude's code through programmatic tool calling are excluded too. Slow shell commands need a custom tool of their own.

**The deploy gate lives in our code.** While the scan is running, Claude can call a risky tool such as `deploy` before the check has passed. Our handler for `deploy` verifies the scan's outcome itself.

**We enforce the wait limit.** The wait tool is declared like this:

```json
{ "type": "wait_20261101", "name": "wait", "max_wait_seconds": 600 }
```

The API passes `max_wait_seconds` on to Claude without enforcing it, so the loop applies the 600 seconds. Claude can call `wait` in any response, even with nothing running, and the loop has to answer those calls.